**We run a Console organization, and I assumed I could promote our new team lead to admin by posting `"role": "admin"` to the Update User endpoint. That should work, right?**

That won't work, because `admin` cannot be assigned through the API. For Console and API organizations, the Claude API's beta Update User endpoint (`POST /v1/organizations/users/{user_id}`) accepts four roles: `user`, `developer`, `billing` and `claude_code_user`. Your script can move a member to any of those four, but making someone an admin is outside what this endpoint does. The list of accepted roles depends on the organization type, and Claude Enterprise organizations have a different one, made up of `user` and `managed`.